**Q: I set a connector to "Blocked" in one of our Claude Enterprise custom roles, yet a member with that role can still use it. Shouldn't the block win?**

Between roles, it doesn't. Connector permissions are additive across custom roles, and the most permissive grant applies. If that member also holds a second role that grants the connector, your block has no effect on them. To find the cause, open the role in Organization settings > Roles and check the connector's row on the Connectors tab. A warning appears there when other roles grant the same connector at a different level, naming those roles and linking to them. Save your work before following a link, because you'll be asked to discard any unsaved edits when you open the linked role.